**Two things a system message can carry: content and effort**

In the Claude Messages API, on supported models such as Claude Opus 5.6, an entry in the `messages` array may have `"role": "system"`. Its usual payload is content, written as a plain string or as content blocks, exactly as for a `user` or `assistant` turn. The instruction takes effect where it stands and covers the conversation from there forward.

```json
{ "role": "system", "content": "From now on, write all SQL as parameterized queries." }
```

The second payload is a setting. A system message can include `output_config.effort`, which changes the effort level partway through the conversation. This per-message effort capability is in beta.

The payload decides where the message may go.

*Content* means `text`, `tool_addition` or `tool_removal` blocks. A message holding any of them has a requirement on each side. Directly before it must come a `user` turn, or an `assistant` turn whose end is a server tool result; a `user` message delivering `tool_result` blocks qualifies. Directly after it must come an `assistant` turn or the end of `messages`. Every other spot produces a 400 error, and that includes the gap between an `assistant` `tool_use` block and the `tool_result` answering it.

*Effort only* describes a message whose `content` is empty and which does nothing except set `output_config.effort`. Any kind of turn may precede it, but it is added after everything that has already been sent.

The looser rule disappears when the two kinds touch. The API evaluates a run of consecutive `system` messages as a group, so an effort-only message standing beside a content-carrying one is held to the content rule. An application that changes effort and adds an instruction in the same step should therefore pick a position that is legal for the instruction.